# Worked example: a developer moves a Max account into a Claude Team organization

Dara has a personal Claude account on the Max plan, on the same email address as her company's Team organization. Before migrating, she sorts what the account holds.

**Three projects.** Two move with their instructions and files, including one she used with Cowork. Anthropic had switched the third to the new version of projects (beta), and projects on that version don't move, nor do their chats. She'll receive only its earlier version, an archived project holding the chats from before the switch.

**Claude Code.** Her cloud sessions (web, scheduled tasks, and mobile) don't move. Her Claude Code memory and personal settings such as tool settings, notification preferences, and consents do, unless her organization account already has its own values set.

**Memory from chats and projects.** The organization has memory turned on, so it moves, though the organization's settings may hold some of it back. With memory turned off, it wouldn't move.

**Two custom skills.** No migration path exists for skills. She opens Customize > Skills, clicks each skill, clicks "..." and selects "Download."

**Connections.** Her connections to apps and services will be turned off, so she lists them in order to reconnect each from the organization account. A custom connector she added herself has to be added again, and the organization's policy may not allow it.

**One Cowork task that runs only on her computer.** A banner on the task says so. The task and its connected folders stay on the laptop but don't move, so she copies what she wants to keep.